A marathon organizer's developer wants a complete volunteer handbook from an agent. So far she has sent "please improve section three" messages by hand until the draft looked finished, which ties her to the chat for an afternoon.

Claude Managed Agents (beta) covers this with an outcome, which turns a session from conversation into work. She describes "done" in a rubric, a Markdown list of gradeable criteria, and sends it in a `user.define_outcome` event. The harness then iterates, grades and revises by itself. The loop ends in one of three ways: the handbook meets the rubric, `max_iterations` is reached, or the run is interrupted.

```python
client.beta.sessions.events.send(
    session_id=session.id,
    events=[{
        "type": "user.define_outcome",
        "description": "Write the race-day volunteer handbook",
        "rubric": {"type": "text", "content": RUBRIC_MD},
    }],
)
```

In this Python call, `RUBRIC_MD` holds criteria such as "lists every aid station with its opening time".